A product deployed on several clouds, including Amazon Bedrock and Microsoft Foundry (hosted on Azure), can get Messages API answers with no up-front reasoning everywhere by choosing among six Claude models. Three of them require `high` effort or lower: Claude Sonnet 5.5, Claude Haiku 5.5 and Claude Opus 5. The remaining three that support turning off thinking across all supported platforms are Claude Haiku 4.5, Claude Sonnet 5 and Claude Opus 4.8.